**Q: I honestly can't tell which Claude Cowork plugin suits my job. Can Claude just recommend one?**

It can. Start a new Claude Cowork conversation and type:

```
/setup-cowork
```

This runs a skill that opens with a short interview. Claude asks about the type of work you do, then suggests the plugin (a packaged set of skills built around a job) that would best meet your needs. You can add the suggested plugin right from the chat and try it out in that same conversation. After it's installed, customize it for your team.